**Shutting down a desktop backend in the right order**

Tool calls may still be in flight when a computer toolset driver in the Anthropic TypeScript SDK is shut down, so the backend (a VNC client, for instance) is the last thing to release. The waiting is done by the parent class's implementation. In a `BetaAbstractComputerToolset20260801` subclass, that puts `await super.close()` at the top of the overridden `close()` method.

```ts
override async close() {
  await super.close();
  await this.backend.close(); // only after in-flight calls have been waited for
}
```